**Comparison: four Anthropic finance agents that review or flag**

Anthropic's ten pre-built finance agent reference architectures, each a template for one financial services workflow, are split into two groups. Research and client coverage holds Pitch builder, Meeting preparer, Earnings reviewer, Model builder, and Market researcher. Finance and operations holds General ledger reconciler, KYC screener, Month-end closer, Statement auditor, and Valuation reviewer. Four of the agents that examine documents make a useful comparison, two from each group.

**What they read.** Earnings reviewer reads transcripts and filings. Market researcher synthesizes news, filings, and broker research as it tracks sector and issuer developments. KYC screener reviews source documents, KYC being the onboarding checks a compliance team runs on new clients. Statement auditor reviews financial statements.

**What they raise or look for.** Earnings reviewer flags thesis-relevant changes. Market researcher flags items for credit and risk review. KYC screener packages escalations for compliance review. Statement auditor looks at consistency, completeness, and audit-readiness.

**What else they do.** Earnings reviewer updates models in addition to reading and flagging. KYC screener assembles entity files.

**Which group they sit in.** Earnings reviewer and Market researcher are research and client coverage agents, whereas KYC screener and Statement auditor belong to finance and operations.

Market researcher and KYC screener are alike in directing their output to a named kind of review, credit and risk in the first case and compliance in the second. Earnings reviewer and Market researcher share filings as an input but differ in the rest: transcripts for the former, news and broker research for the latter.